**Runbook: one screenshot round trip for a browser use agent on a HiDPI display (Python)**

The setup is an agent built on Claude's browser use toolset with a standard-resolution-tier model. Captures are 3840x2160 pixels and the display scale factor is 2, so logical coordinates are half of screenshot pixels. The same procedure holds for the computer use toolset and for zoom images.

1. **Shrink the capture before returning it.** A `tool_result` screenshot or zoom image that exceeds the model's limits is answered with a validation error, because the API does not resize these images. The largest 16:9 size that fits the standard tier is 1456x819.
2. **Record both sizes.** The conversion needs the size you sent and the size you captured.
3. **Clamp Claude's point** to the size you sent. A coordinate can land slightly outside the image, and scaling it unclamped would target a position off the screen.
4. **Normalize, then scale to the capture.**
5. **Divide by the display scale factor** to get logical coordinates for the click.

```python
sent_w, sent_h = 1456, 819
shot_w, shot_h = 3840, 2160
scale_factor = 2

screenshot = screenshot.resize((sent_w, sent_h))  # Pillow image

def to_logical(x, y):
    x = min(max(x, 0), sent_w)
    y = min(max(y, 0), sent_h)
    rel_x, rel_y = x / sent_w, y / sent_h
    return (rel_x * shot_w / scale_factor, rel_y * shot_h / scale_factor)
```

A click returned at (364, 273) normalizes to (0.25, 1/3), corresponds to (960, 720) in the capture, and becomes (480, 360) in logical coordinates. Skipping step 5 would send the click to (960, 720), twice as far from the top-left corner as intended. On a display where screenshot pixels equal logical coordinates, step 5 is unnecessary.